A file resource in Claude Managed Agents (beta) is an object with `type` set to `"file"`, a `file_id` from a Files API upload, and an optional `mount_path`. It goes in the `resources` array (`Resources` in C# and Go), next to `agent` and `environment_id`, when the session is created. In Python, with an existing agent, environment and uploaded file:

```python
session = client.beta.sessions.create(
    agent=agent.id,
    environment_id=environment.id,
    resources=[
        {"type": "file", "file_id": file.id, "mount_path": "/data.csv"},
    ],
)
```

This entry makes the file readable at `/mnt/session/uploads/data.csv`.